**One shared env file for the whole service, token included?**

*To keep things tidy, I want to add `ANTHROPIC_AUTH_TOKEN` to the environment file that all our processes load. Our services authenticate to the Claude API through Workload Identity Federation, and the token would just be handy for ad hoc cURL tests.*

Leave it out of that file. Wherever `ANTHROPIC_AUTH_TOKEN` is set, it takes precedence over the Workload Identity Federation settings, so every process that loads the shared file would have its federation settings overridden by your test token. The variable is meant to hold an access token, obtained by exchanging a workload's identity token, for a cURL request to read. Open a shell for the test, set the variable in that shell alone, and run cURL there.